The best practices for writing tool functions, the Python functions that Claude can call in an application built with the Claude API, come down to three guidelines. First, use descriptive names for the function and its parameters. Second, validate inputs and raise errors when required parameters are empty or invalid. Third, provide meaningful error messages, because Claude can see them and might retry the call with corrected parameters.